A desktop technician at a logistics firm has a Mac, an Arm-based Windows tablet and an x64 Windows workstation on his bench. He needs to test each one before Claude Desktop on third-party (3P) goes out. He assumed that one test file would work on all three.

The Claude Desktop readiness check, which confirms that a device can run the virtual machine Claude uses for tasks, comes as five separate downloads: macOS (universal), Windows arm64, Windows x64, Linux arm64 and Linux x64. The workstation's copy comes from:

```
https://claude.ai/api/desktop/win32/x64/cowork-readiness-check/latest/redirect
```

The tablet needs the `win32/arm64` address and the Mac needs `darwin/universal`, with the rest of the URL unchanged. On these three machines, opening the downloaded program runs the check. A ready device reports **This computer is ready for Claude's workspace**. The Linux versions are run from a terminal instead.